Large changesets need a diff tool that stays fast, and viewing an HTML file or a PDF is easier when it opens in the same app. Anthropic addressed both points on April 14, 2026. One component was rebuilt for performance on big changesets, and another, which also runs local app servers, gained in-app opening of HTML files and PDFs. They are the faster diff viewer and the expanded preview pane of the Claude Code desktop app.